`thinking`, effort, `max_tokens` and response handling are the four things to update when Messages API code that ran without thinking moves to Claude Sonnet 5.6. Set `thinking: {"type": "adaptive"}` or remove the field. Begin with effort at `low`. Increase `max_tokens` by the amount recommended for the use case; Java and PHP call it `maxTokens`, while C# and Go call it `MaxTokens`. Last, make the code cope with thinking blocks appearing in responses.